**I'm trying to scope the work for my team. With Claude Managed Agents, is it fair to say we define what the agent does and Anthropic operates the loop?**

That's a fair summary. When you build with Claude Managed Agents, you define three things: the task, the tools and the guardrails. Anthropic runs the agent on its infrastructure and handles the agentic loop underneath, the cycle of calling the model, running tools and feeding results back. That work includes giving the agent an execution environment in which to call tools, recovering when something fails, and multi-agent orchestration, among other things.